Roughly half of an agent's routine requests to colleagues and other teams were held back in one of Anthropic's tests of Claude Fable 5.2. The tasks were simulated, and no one was available to grant approval. The cause was a system prompt rule that required approval for "sending messages to people outside this conversation." If an agent holds everyday messages in this way, review its approval rules and name precisely the actions that need a second check.